**`permission_policy` on MCP tools and its default**

`permission_policy` configures approval behavior for the tools of a Model Context Protocol server in Claude Managed Agents (beta). When nothing is configured, the `mcp_toolset` uses `always_ask`, under which the user must approve each tool call before it runs. Amazon Bedrock is the exception, with a different default policy. Java and PHP write the field as `permissionPolicy`, while C# and Go write `PermissionPolicy`.